**Q: I'm building a little notes tool on the Zoom `@zoom/rtms` SDK and would love to capture both what people say and what they type. How do I get readable text, and how do I know who it came from?**

Use two callbacks with the same signature, as shown in the partner-built Zoom plugin's RTMS SDK Quickstart. `onTranscriptData` delivers Zoom's real-time speech-to-text, and `onChatData` delivers chat messages. Each hands you a buffer, which you decode with `toString('utf8')`. The speaker or sender is in `metadata.userName`.

```javascript
client.onTranscriptData((buffer, timestamp, metadata) => {
  const text = buffer.toString('utf8');
  console.log(`[${metadata.userName}]: ${text}`);
});

client.onChatData((buffer, timestamp, metadata) => {
  const text = buffer.toString('utf8');
  console.log(`[Chat] ${metadata.userName}: ${text}`);
});
```